A former accountant has a working prototype of a bookkeeping tool and no paying customers yet. Coding is not what worries him. He wants to hear how other people chose what to make and got to their first sale.

The Founder stage at Anthropic's Code with Claude: Extended Tokyo, scheduled for 11 June 2026, was billed around those questions. Attendees were invited to sit in with founders and technical leaders from startups built on Claude as they walked through three things: the bets they made, the road from prototype to first revenue, and the judgement calls they had made. Anthropic framed the track with this claim: "When anyone can build, the founder's edge is knowing what to build and sticking with it."